**Q: How do I tell from the Claude Compliance API when chat or Claude Design got turned on or off for our organization? I searched the results for "claude_design" and found nothing.**

The Claude Design identifier has an extra `ai` in it: the type is `claude_ai_design_enabled`. Chat uses the type `chat_enabled`. Both are entries in the `updates` array of a `ClaudeOrganizationSettingsUpdated` activity, which you get from the activity feed at `GET /v1/compliance/activities`. The `chat_enabled` entry records a change to the organization's chat setting, and `claude_ai_design_enabled` records a change to its Claude Design setting. Each one carries a `current_value` and a `previous_value` that are a boolean or null.

```json
{
  "type": "claude_ai_design_enabled",
  "current_value": true,
  "previous_value": false
}
```